After an update, one biostatistician's Mac began showing Claude Science as a separate window, while her neighbor's Mac kept opening it in the browser. On a Mac, the Claude Science desktop app opens either in a browser tab or in its own window, and who owns the installed copy explains the difference.

An update that a member installs from inside Claude Science can switch it to its own window, but only if the member's account owns the installed app and can replace it. A copy that device management installed as root never switches. On a shared Mac the change reaches everyone: once the owning account switches the app, it opens in its own window for every account that opens that copy.

The standalone app has closed (access ended December 16, 2026, or January 8, 2027 for Enterprise). Claude Science is now in Claude.